When a request to retrieve an organization invite by ID succeeds on the Claude API, the response holds a single object describing that invite. The request in question is `GET /v1/organizations/invites/{invite_id}`, known as the Get Invite endpoint, and its example success response has HTTP status 200. The returned object is called `OrganizationInvite`.